Projects came first and skills came later in group sharing on Claude Enterprise. Users were already able to share a project with a group when Anthropic's Claude changelog entry of August 13, 2026 extended that ability to skills, as a beta. The entry that made the extension is called "Share skills with groups."